A freelance developer has been hired to build an assistant that manages a client's inbox. Staring at a blank design document, he cannot decide which abilities the assistant needs or how to organize them.

Anthropic offers a frame for this in its September 29, 2025 article "Building agents with the Claude Agent SDK." In Claude Code, Claude often operates in a specific feedback loop:

```
gather context -> take action -> verify work -> repeat
```

Anthropic presents this loop as a useful way to think about other agents and the capabilities they should be given. The developer can go through it stage by stage, asking how his agent will gather context, how it will act and how it will check its work. The article illustrates the loop by walking through how an email agent might be built with the Claude Agent SDK, which closely resembles his project.